`max_completion_tokens` and `max_tokens` are both fully supported in Claude's OpenAI SDK compatibility layer, so either one can set output length. `stream` and `stream_options` have full support too, `stop` works for all non-whitespace stop sequences, and `model` must hold a Claude model name. In Python, with `client` as an `OpenAI` client whose `base_url` is `https://api.anthropic.com/v1/`:

```python
response = client.chat.completions.create(
    model="claude-opus-5-6",
    max_completion_tokens=4000,
    messages=[{"role": "user", "content": "Name three rivers."}],
)
```